# Questions and answers: hook and mod approvals across Claude Code permission modes

A `PreToolUse` hook is a shell command that Claude Code runs before the permission prompt. A mod that handles the `tool.check` event answers after those hooks. The permission mode changes what either approval achieves.

**Can a hook approve a file edit in plan mode?**
No. Its `"allow"` has no effect on file edits or other calls that aren't read-only, so they are prompted, blocked, or approved as if no hook existed. Claude Code still applies the hook's `updatedInput`. `ExitPlanMode` alone differs: `"allow"` plus `updatedInput` runs it without a prompt.

**Can a mod?**
A `tool.check` mod can block such a call in plan mode but can't approve it. That holds even with no managed settings, no `managed-mcp.json` file, and no Team or Enterprise `/login` as the session's credential.

**How does the plan mode limit end?**
Approve the plan, or switch to a different permission mode.

**Does the auto mode classifier get the last word over a hook?**
Not over a hook in a settings file or a plugin's `hooks/hooks.json`. The classifier reviews actions in your place, but such a hook can approve what it would block, for instance by returning `"allow"` for `rm -rf`. Exiting 0 with no output leaves the decision to auto mode.

**What can a mod do in auto and `dontAsk` modes?**
In the setup lacking all three items above, a call the mod approves can run without a classifier check in auto mode. In `dontAsk` mode, it can approve a call that nothing except the mode would deny.